`/ip-legal:ip-clause-review`, `/ip-legal:oss-review` and `/ip-legal:portfolio` are commands in the ip-legal plugin of Anthropic's Claude for Legal. The first reviews intellectual property clauses such as assignment, license and warranties. The second checks compliance with open source licenses. The third tracks IP portfolio deadlines and renewals. Alongside them runs ip-renewal-watcher, a scheduled agent that delivers a weekly report of IP portfolio deadlines. All of their output is draft material for attorney review.